# How to embed a Zoom meeting in a web page with Component View

These steps follow the minimal flow in the Zoom plugin's "Custom Meeting UI (Web)" guide, part of Anthropic's knowledge-work-plugins repository. They use Zoom Meeting SDK Component View, which shows a real Zoom meeting inside your page layout.

**1. Create a backend signature endpoint.** The signature needed to join is generated on the backend, and the browser fetches it from there.

**2. Create one `ZoomMtgEmbedded` client instance in the browser.**

```javascript
import ZoomMtgEmbedded from '@zoom/meetingsdk/embedded';

const client = ZoomMtgEmbedded.createClient();
```

**3. Initialize the client with a real DOM container.** The container is passed as `zoomAppRoot`. The guide's example adds a language and two flags set to `true`:

```javascript
await client.init({
  zoomAppRoot: document.getElementById('meetingSDKElement'),
  language: 'en-US',
  patchJsMedia: true,
  leaveOnPageUnload: true,
});
```

**4. Join with the backend-generated signature plus the meeting credentials.**

```javascript
await client.join({
  signature,
  sdkKey,
  meetingNumber,
  userName,
  password,
});
```

**5. Handle join and init errors explicitly in UI state.** Failures from either call should be reflected in the state of your interface.

The guide's minimal architecture puts the browser's work in this order: fetch the signature from the backend, call `ZoomMtgEmbedded.createClient()`, call `client.init({ zoomAppRoot })`, and finish with `client.join({ signature, sdkKey, meetingNumber, userName, password })`. Initialization therefore always precedes the join.